# Troubleshooting: skill and spend limit entries in the Compliance API feed

These entries apply to reports built on `GET /v1/compliance/activities`, the activity feed of the Claude Compliance API.

## Skill downloads are missing from a skill report

Check the `activity_types[]` filter. Downloading is a separate activity type from creating or deleting a skill version. It is recorded as `platform_skill_version_content_downloaded`, which means that the content of a skill version was downloaded through the Skills API. The activity gives the skill's tagged ID in `skill_id` and the version that was downloaded in `version`.

## It is unclear which call produced a skill version activity

Two activity types map to specific endpoints:

- `platform_skill_version_created` is logged when a version is created with `POST /v1/skills/{skill_id}/versions`.
- `platform_skill_version_deleted` is logged when a version is deleted with `DELETE /v1/skills/{skill_id}/versions/{version}`.

Both hold `skill_id` and the version number in `version`, which is a string. Matching on those two fields pairs a deletion with the earlier creation.

## A new spend limit looks 100 times too high

The `limit_usd` field of `platform_spend_limit_created` counts USD cents rather than dollars. A value of 250000 describes a $2,500 threshold. This activity records the creation of an org-level fixed-dollar spend limit, and its `limit_action` field states what happens at the threshold: `notify_only` or `notify_and_pause`. Both fields are optional and may be null, so test for a value before dividing by 100.

## The report stops early

A short page does not signal the end of the feed. A page can hold fewer than `limit` activities while `has_more` is `true`, so continue paging until `has_more` is `false`.